`MessageCountTokensTool` is the union type used by `MessageCountTokensParams.Tools` in the Claude API C# SDK. It describes the tools passed to a token counting call, `client.Messages.CountTokens`. It is a separate type from `ToolUnion`, which `MessageCreateParams.Tools` uses for creating messages. When the difference matters to the code being written, the C# compiler reports it.